**A Claude Enterprise role has an "access all" permission, so surely that includes models and the admin panel?**

It includes neither. On an `organization` permission of a custom role, two `action` values are blanket grants. `capability_access_all` covers every product feature. `capability_access_all_ga` covers every stable product feature, meaning each one not labeled beta or research preview.

Three things fall outside both variants: model access, the admin-panel permissions whose names start with `permission_`, and `inference_hooks_inspection`. A role holds `inference_hooks_inspection` only through a row that names it. To see which variant the role has, read its rows through the Admin API with `GET /v1/organizations/rbac_roles/{rbac_role_id}/permissions` and a key that has `read:members`.